**Our "regenerate" button yields near-identical page designs on Claude Sonnet 5. How do we get real differences between runs?**

Ask for choices before code. Claude Sonnet 5 doesn't accept `temperature` (setting it returns a 400 error), so the recommended route to meaningfully different design directions across runs is a proposal step in the prompt:

```text
Before building, propose 4 distinct visual directions tailored to this brief (each as: bg hex / accent hex / typeface, plus a one-line rationale). Ask the user to pick one, then implement only that direction.
```

Each option arrives as a background color, an accent color, a typeface, and a short reason. This breaks the default style that Claude Sonnet 5 might settle into on open-ended briefs, and the user controls which direction gets built.